**A sign-in three minutes after the last read still sees old metadata**

Suppose Claude saved OAuth metadata for a Claude Enterprise MCP tunnel connector three minutes ago, you edited it, and a member signs in now. The copy isn't old enough to be replaced. Once it passes 5 minutes of age, a sign-in makes Claude reread the MCP server's and the authorization server's metadata as a pair. This timing holds when both reads succeed, and it belongs to connectors using a Tunnel OAuth configuration or split metadata.